**Worked example: picking up Claude Code background sessions after a reboot**

Mara dispatched several tasks from Claude Code's agent view, the research-preview screen for background sessions, and then her laptop restarted. The restart stopped all her running sessions, so once it was back on she listed them from her shell:

```bash
claude agents
```

Two rows read `Needs input`. In the flaky-test session, Claude had finished its turn with a question and was waiting for her answer. In the bug-fix session, she had attached after a similar turn and typed her answer, and Claude was still working on it at shutdown. Both cases show as `Needs input` after a restart.

Later she resumed a stopped pull request review conversation in a separate terminal and forgot about it. Replying to its row in agent view produced `Can't open — this session is running in`, meaning another process on the machine held the saved conversation. A `claude -p` run can cause the same message. Her choices were to continue in that terminal, or to exit the process or let it finish and open the session again. She exited it and reopened the row.

Her reply, "check the migration file too", didn't need retyping. Claude Code saves a reply typed with a refused attempt and sends it the next time the session starts. Had the reply been prefixed with `/` or `!`, it would not have been saved.

A last stopped row answered with `This conversation is already open in another running Claude session`. That wording points to another background session holding the conversation. Mara could have stopped that session and opened this one again, but she used the running one instead.